Ben, a data analyst new to remote machines, typed his server's address into Claude Desktop and got a series of pop-ups. He's tempted to click through them all.

They appear after selecting **Test connection** while adding an SSH connection, which lets Claude Code run on a remote machine. Desktop can show three dialogs, and each asks for something different:

* `Connect to SSH host?`: Ben selects **Connect** only for a host that he trusts.
* `Connect to <host> for the first time?`: he checks the host key, which proves which machine he's reaching, before selecting **Trust and connect**. Checking means comparing the fingerprint shown with the machine's own, and not connecting if they differ or he can't check them.
* A login prompt, shown if `ssh` needs one: he enters the password, key passphrase, or one-time code.